An "external source of truth," in Anthropic's Education Report "How people check Claude's work," is whatever a person verifies Claude's output against outside the conversation, and its form varied by task among the 129 Claude Academy participants interviewed. Code usually involved tests. Research and analysis relied on cross-checks against sources and on second opinions. Writing depended on domain knowledge and a careful read by a peer to judge fit.